When a customer's user profile shows **Linked** through a different Claude organization than before, the app has finished an organization move in Linked billing (Claude Platform OAuth, beta). Getting there starts with ending the old connection, which either you or the customer, on their Linked platforms page, can do. A new approval follows, given for the other organization with an unchanged user profile and scope. Finally, your back end overwrites the earlier `connection_id` with the new connection's ID and, where your app uses OAuth tokens, stores the fresh ones.